"I found eleven bad instructions, so we should save a fortune," a developer tells her lead after reviewing the prompt of a Claude-powered agent that triages bug reports. The lead asks how much. She has no number.

Her review was a prompt audit, an early step in an eval-driven cost-reduction search for a Claude app. An audit shows what is wrong with a prompt. It cannot show what that wrongness costs, because only measurement does that, and the prompt should not be assumed to be where the spending lives.

To get a number, she freezes the model, names a cost bar that the cleaned prompt must come in under, and runs the cleaned prompt on her eval. In one measured case, a prompt that audited as an obvious cost win saved nothing once it was cleaned.